**Porting guide: MCP session fields in the Java, PHP, C# and Go SDKs**

Code that runs Claude Managed Agents (beta) sessions with Model Context Protocol (MCP) servers touches a handful of fields whose spelling changes by SDK language. This Python call is the starting point:

```python
session = client.beta.sessions.create(
    agent=agent.id,
    environment_id=environment.id,
    vault_ids=[vault.id],
)
```

| Python | Java | PHP | C# | Go |
| --- | --- | --- | --- | --- |
| `vault_ids` | `vaultIds` | `vaultIDs` | `VaultIds` | `VaultIDs` |
| `mcp_server_url` | `mcpServerUrl` | `mcpServerURL` | `McpServerUrl` | `MCPServerURL` |
| `allowed_hosts` | `allowedHosts` | `allowedHosts` | `AllowedHosts` | `AllowedHosts` |
| `allow_mcp_servers` | `allowMcpServers` | `allowMCPServers` | `AllowMcpServers` | `AllowMCPServers` |
| `mcp_server_name` | `mcpServerName` | `mcpServerName` | `McpServerName` | `MCPServerName` |
| `retry_status` | `retryStatus` | `retryStatus` | `RetryStatus` | `RetryStatus` |

The first row lists vault IDs at session creation. Vaults are credential collections, registered once, from which the session draws its MCP credentials.

The second row belongs to a `static_bearer` or `mcp_oauth` credential. Matching works by URL, so it must refer to the same server as the `url` in the agent's `mcp_servers` entry. On Amazon Bedrock, AgentCore Gateways replace server URLs.

Rows three and four sit in the environment's networking. When `limited` networking makes session creation return a 400 error over an MCP host, add the host to the allowed list, or set the flag to `true` to disable the host check.

The final two rows appear on the `session.error` event, whose type is `mcp_connection_failed_error` or `mcp_authentication_failed_error`.